**I added `input_examples` to my tools. If I defer them for tool search, do the examples get lost?**

They are kept. Tool use examples, supplied in a tool's `input_examples`, are compatible with tool search in the Claude API. A tool marked `defer_loading: true` stays out of the context window until Claude finds it through a search. At that point the API expands the tool's reference into its definition, and the `input_examples` are expanded together with it.

Claude therefore gets the examples at the same time as the discovered tool's definition. Leave them on the deferred tool and keep sending that full definition in the `tools` array on every request. You don't have to make a tool non-deferred just to use examples with it.